**Access and connection errors in Claude Tag**

Access and connection errors are the class of Claude Tag problems in which Claude usually did respond in Slack but couldn't reach something the request needed. That may be a connected service, a repository, or a capability that the sender's seat doesn't include. A channel still set to **Legacy (disabled)** shows a different symptom: it gets a notice or no reply at all, not an access error.